Skipping client-side schema checking for one tool is done at the point where the tool is registered. By default, the Anthropic Java SDK inspects the schema generated from a tool class and throws an `IllegalArgumentException` on things its check rejects, `pattern` and `default` among them. Its rules differ somewhat from the Claude API's supported subset of JSON Schema. To hand the decision to the API for a single tool on a beta request, import `com.anthropic.core.JsonSchemaLocalValidation` and pass `JsonSchemaLocalValidation.NO` after the class. With two tool classes, `GetWeather` and `ParseJSON`, on a beta `MessageCreateParams.Builder` named `createParamsBuilder`:

```java
createParamsBuilder
    .addTool(GetWeather.class, JsonSchemaLocalValidation.NO) // check left to the API
    .addTool(ParseJSON.class);                               // checked locally, the default
```